While preparing a research assistant for a materials lab, a developer keeps a personal notes file of configuration keys that she has guessed at or copied from colleagues. She also hits a puzzle: a setting that Anthropic's self-hosted documentation plainly shows is rejected by her server.

The archive for self-hosted Claude Managed Agents already includes a replacement for her notes. At its top level is `cma-server.example.yaml`, which annotates the common setting keys. It covers the common keys, so she can read it to see what they are before editing her real settings file.

The rejected setting has a separate remedy. When a self-hosted Claude Managed Agents server refuses a setting that the self-hosted documentation shows, the step to take is to upgrade the server.